An architect joins a design review from her phone through the firm's portal, which embeds Zoom meetings. She can watch a colleague's drawings and see the shared sketch board, yet she cannot present her own screen or add a mark.

This matches the feature matrix in the browser support reference of the Zoom plugin, a partner-built Claude plugin in the anthropics/knowledge-work-plugins repository. In the Zoom Meeting SDK for Web, sending a screen share, giving remote control and editing a whiteboard work on Chrome, Firefox, Safari and Edge, but not on iOS/iPadOS or Android. Receiving a screen share and viewing a whiteboard work on all six platforms, which is why watching went fine.

To present or draw, she switches to a desktop browser. If that browser is Safari and the portal uses the SDK's Client View, sharing needs Safari 17+ with macOS 14 Sonoma+.